After adding one new deny rule for the mobile team, an administrator at a retail chain finds that the team's older Claude Code rules have vanished. She had sent only the new rule and expected it to be merged with the rest.

The endpoint `POST /v1/organizations/claude_code/managed_settings/rbac_groups/{rbac_group_id}` treats its `settings` body parameter as the whole settings document. It is a JSON object of Claude Code managed settings, and it replaces any document stored for that RBAC Group. To fix the problem, she sends the complete object, with old and new rules together.

The document can be at most 1 MiB. That size is measured as compact JSON with non-ASCII characters written as Unicode escapes, so such characters count in their escaped form. The Claude Code Managed Settings API is in beta, for Claude Enterprise organizations only, and needs the header `anthropic-beta: ce-claude-code-managed-settings-2026-10-06`.